**ngrok for local Zoom chatbot development**

ngrok is the tool that the build-zoom-team-chat-app skill uses to expose a local server while developing a Zoom Team Chat chatbot. The skill, part of the partner-built Zoom plugin in Anthropic's knowledge-work-plugins repository, installs it globally with npm and points it at port 4000. The HTTPS URL that results, with a path such as `/webhook` added, is entered as the Bot Endpoint URL in the Zoom Marketplace.

```bash
# Install ngrok
npm install -g ngrok

# Expose local server
ngrok http 4000

# Use HTTPS URL as Bot Endpoint URL in Zoom Marketplace
# Example: https://abc123.ngrok.io/webhook
```